A strategy manager at a shipping firm spends her mornings switching between a chat with Claude and a pile of downloaded forecast reports, copying paragraphs across whenever she wants to ask about demand in a particular region. She wants Claude to draw on that research itself. The Oxford Economics MCP connector, a plugin in the Claude marketplace, is built for this. It gives Claude access to Oxford Economics' research, reports, and economic data and forecasts, and it is meant to help users answer questions about economies, markets, sectors, and regions. Her questions fall under regions and sectors, both within that scope. The plugin's marketplace page has an "Add to Claude" link, and it tells organisations to contact Oxford Economics about upgrading their account for MCP access.